A language-tutoring agent built on Claude is meant to save notes about each learner and consult a dictionary lookup tool. Its developer has an eval that prints a score, and she is ready to start tuning prompts against it. Nobody has confirmed that the notes saved during an eval run can be retrieved.

Before trusting any score, she should run a one-off probe showing that each mechanism the score depends on takes effect end-to-end. That applies to a memory store the agent writes to, a tool it should call, or a file it should read. For the learner notes, she writes a value and reads it back through the same path the eval uses. For the dictionary, she confirms that the tool shows up in the agent's tool list.